The plan-payroll chain in Anthropic's Small Business plugin stages the run in Gusto when Gusto is connected, and the owner submits it. Its `payroll-prep` step writes the approved inputs with `update_payroll`; `run_payroll` is never called. Staging holds only when the connected system actually returned a roster and a schedule. If it reports employees but delivers none, payroll-prep stops the staging path, and the chain ends on the run sheet (the person-by-person payroll listing), with that outcome stated plainly.